**Q: I take payments through Square but haven't hooked up any accounting software. Where would the proposal-builder skill in Anthropic's small-business plugin even find my past jobs to price from?**

A: With no ledger connected, the skill uses a payments connector's charge history by customer, and Square is one of the three it names, along with PayPal and Stripe. That history shows totals only, so the line arithmetic has to come from you.

A connected ledger gives more: invoices with line detail from MYOB, NetSuite, QuickBooks, Xero or Zoho Books, which show what was actually billed. The skill also draws comparable jobs from past proposals in Drive or M365, an uploaded price list or rate card, and anything you paste in.